**Q: Zero Trust in a nutshell: what's the premise, and what are the core principles?**

As Anthropic's guide on Zero Trust for AI agents puts it, the premise is "trust nothing, verify everything, assume breach has already occurred." That premise takes the place of perimeter-based security. The framework is defined by three principles:

1. **Never trust and always verify:** authenticate and authorize every access request, wherever it originates.
2. **Assume breach:** design systems expecting compromise, and limit the damage an attacker can do.
3. **Least privilege:** give each identity only the minimum access a specific task needs.